`DELETE /v1/messages/batches/{batch_id}` is the Message Batches API endpoint that deletes a message batch, a group of Claude Messages requests submitted for asynchronous processing. It can be called at any time after processing. The `{batch_id}` segment of the path identifies the batch to remove.

```
DELETE /v1/messages/batches/{batch_id}
```

A batch that is still in progress must be canceled before it can be deleted.